Why would admin CLI commands that take the server API key all begin to fail on a self-hosted Claude Managed Agents server? One cause is that the server has been told to refuse that key on every route. The switch responsible is `auth.refuse_server_api_key`, which is `false` unless someone changes it in the YAML settings file, the only place where it can be set. Enabling it requires one or more OpenID Connect issuers under `auth.issuers`.